Before every live sale, an auction house switches its cataloguing plugin to an approved build. The script then sleeps for five minutes and polls, on the guess that the change needs time to spread and adds an entry to the version history.

Both guesses are wrong for the Claude Enterprise Plugins API. `POST /v1/organizations/plugins/{plugin_id}` points an organization-owned plugin at an existing version. No files are uploaded, no version is created, and members have the change before the response returns. The sleep can go.

```python
client = anthropic.Anthropic()

plugin = client.organization.plugins.update(
    "plugin_01Hq3vX8kZcN2mB7pR4tY9wL",
    served_version_id="pluginver_01Jd5sK2nQ8wE4rT6yU1iO3p",
)
print(f"served_version_id: {plugin.served_version_id}")
```

This Python call needs `write:plugins` and returns the full plugin object, with `served_version_id`, `latest_version_id`, `manifest_version`, `content_scan` and `components`. It also shows `served_version_pinned: true`, because success pins the plugin, and a pinned plugin cannot be unpinned.